Your servers, your CI, your users, and you yourself all need their networks listed on an organization's IP allowlist, the beta setting that blocks covered requests from any address not on it. The network you are currently connecting from belongs on the list too. Addresses and ranges go in as a comma-separated series, Enter adds them, and the change is completed with **Save** plus a confirmation. The button that starts this is **Add entry** in the Claude Console (Claude Platform) and **Add IP range** in claude.ai (Claude Enterprise).